Key revocation, for self-hosted Claude Managed Agents sandboxes (beta), withdraws an environment service key. That key, `ANTHROPIC_ENVIRONMENT_KEY`, is what authorizes your worker to poll the environment's work queue and submit results to sessions. Revocation is validated on every request, which means it takes effect on the worker's next call. Revoking is the first half of the response to a suspected leak, and generating a replacement key immediately is the second half.